`--state` files should not travel backward between `axt-verify` releases. When an earlier release of Anthropic's verifier for the Access Transparency transparency log (beta) reads a state file that a newer release saved, it reports a verification failure for every event that was waiting for a checkpoint (the log's signed commitment to its entries). If a downgrade might be needed, duplicate the state file before the newer release runs for the first time, and pass that duplicate to the earlier release when you return to it.